Priyanka, a nursing student, saw a classmate's Android home screen with three Claude buttons on it and wanted the same panel for quick study questions. She didn't know where to begin.

That panel is the Claude Android widget, available on Android 8.0 Oreo and above, and it is added from the home screen itself:

1. Touch and hold an empty area on the home screen.
2. Tap "Widgets".
3. Find and tap "Claude".
4. Drag the widget to the desired location.
5. Release to place it.

The first step calls for an empty area, so Priyanka picks a blank spot between her icons. Once she lifts her finger in the last step, the widget stays where she dropped it, with buttons for a new chat, the camera and voice dictation. If she likes, she can then drag its edges to resize it.